**Q: On Amazon Bedrock, my main model in Claude Code is the same one as my small fast model, just spelled differently. Which AWS region do its requests go to? I've set `ANTHROPIC_SMALL_FAST_MODEL_AWS_REGION`.**

They go to your main AWS region. Claude Code 2.1.335 (December 3, 2026) changed Bedrock and Mantle requests for exactly this case: when the main model is the small fast model under another spelling, its requests use the main AWS region, not the region in `ANTHROPIC_SMALL_FAST_MODEL_AWS_REGION`.

If the two regions differ in your setup, expect those main-model requests in the main region on 2.1.335 or later. The change was limited to Bedrock and Mantle requests in which the main model is another spelling of the small fast model.